A model id that doesn't begin with `claude` can have no effect when it appears next to a gateway address in a user's own settings. Four kinds of id were covered by this change of November 25, 2026, in Claude Code 2.1.332: default, side-request, alias and subagent. The place where such ids are ignored is the Code tab of Claude Desktop on Anthropic's API.